**How to onboard a new engineer with the Claude Admin API (Python)**

The Admin API lets an organization manage its members, invites, workspaces and API keys from code. Onboarding a new engineer in a Claude Console organization involves an invite, a check on that invite, and a workspace assignment.

Start with the credential. Calls that invite people, or that add, change or remove members, are made with an access token carrying the `org:admin` scope, read from `ANTHROPIC_AUTH_TOKEN`. Export that variable and unset `ANTHROPIC_API_KEY`. If both variables hold a value, the Python SDK picks the API key.

Step one sends the invite, giving an email address and an organization role:

```python
import anthropic

client = anthropic.Anthropic()

invite = client.organization.invites.create(email="user@example.com", role="developer")
print(invite.id, invite.email, invite.status, invite.expires_at)
```

Step two checks where the invite stands. The invite list covers pending, accepted and expired invites, so look for the address and read its `status`:

```python
for invite in client.organization.invites.list(limit=10):
    print(f"{invite.id}: {invite.email} ({invite.status})")
```

An invite sent to the wrong address can be deleted by its ID with `client.organization.invites.delete("invite_015gWxHNr6h6TdRPZTmuCGnn")`.

Step three gives the engineer access to a workspace. The workspace ID goes first as a positional argument, and the user ID and workspace role follow as keywords:

```python
member = client.organization.workspaces.members.add(
    "wrkspc_01JwQvzr7rXLA5AGx3HKfFUJ",
    user_id="user_01WxYzAbCdEfGhJkMnPqRsTu",
    workspace_role="workspace_developer",
)
print(member.user_id, member.workspace_role)
```

To confirm the result, call `client.organization.workspaces.members.list("wrkspc_01JwQvzr7rXLA5AGx3HKfFUJ", limit=10)` and look for the engineer's `user_id` and `workspace_role` among the members.